A company still needs its own impact assessment even when a vendor represents that its AI is safe, and this matters most for use cases placed in the elevated or high governance tier (the levels assigned during triage are Standard, Elevated and High). Claude is told to raise this warning when a user leans on the vendor's assurance. The rule is the "The vendor says it's safe" edge case in the use-case-triage skill, which Anthropic's claude-for-legal repository includes in its ai-governance-legal plugin.